A small team runs a library-reservation chat agent with modest traffic and wonders whether automated tuning would pay for itself. They are preparing an estimate and have counted only the test conversations.

A search with the Claude API skill's `hillclimb` command, which tries effort, model and prompt changes against an evaluation set, also consumes tokens of its own. Anthropic's first tau2-bench retail search spent $179 USD on evaluation runs and another $228 USD on the search's own tokens. It moved from Claude Opus 5 to Claude Sonnet 5 and reduced agent token spend from about $1,350 USD to $470 USD at 10,000 conversations a month. The second search, starting from Claude Sonnet 5, took about 19 evaluation runs and $120 USD and kept no change. The team should weigh such a cost against their monthly volume; the command waits for plan approval before spending anything.